Four tools named as numbered steps are listed for reaching India's official statistics through natural language in Claude. The first is `step1_know_about_mospi_api` and the second is `step2_get_indicators`. They are followed by `step3_get_metadata`, and the numbering ends at `step4_get_data`. All four belong to the MCP server of MoSPI, a Claude marketplace listing named after India's Ministry of Statistics and Programme Implementation.